**Briefing: What the `/email-sequence` Command Delivers**

**Subject.** The email-sequence skill belongs to the Marketing plugin in Anthropic's knowledge-work-plugins repository. The plugin is primarily designed for Cowork, Anthropic's agentic desktop application, and also works in Claude Code.

**The deliverable.** Claude is instructed to present a completed sequence in six sections:

1. A sequence overview table giving each email's number, subject line, purpose, timing, primary call to action (CTA) and condition.
2. Full email drafts.
3. A text-based flow diagram showing the email flow, branching paths and exit points.
4. Branching logic notes, a reference list of all conditions, exits and suppressions.
5. A/B test suggestions.
6. Metrics to track.

**Tests.** The fifth section holds 2-3 recommended A/B tests. Candidates are subject lines, CTA text, send time and email length. Claude explains what is being tested, how to split and how the winner is measured.

**Measurement.** The sixth section names the sequence's primary conversion metric. It lists open rate, click-through rate (CTR) and unsubscribe rate per email, and overall conversion rate, time to conversion and drop-off points at the sequence level. A review cadence is recommended too, for example weekly reviews in the first month and monthly reviews afterward.

**Follow-up.** Once the sequence is delivered, Claude is to ask whether the user wants further work. The five offers are revising the copy or tone of any specific email, adding a branching path for a specific scenario, creating a variation for a different audience segment, drafting the A/B test variants for the subject lines, and building a companion sequence. The skill's example of a companion is a post-purchase follow-up after a lead nurture converts.